**Whether user text reaches the collector**

Messages stay out of the data that Claude Desktop on third-party (3P) sends to an organization's OpenTelemetry collector by default, and incognito chats leave no trace in it. The collector does get the signed-in user's identity along with metadata: errors, result counts, token counts, durations, and event names. A project ID is added in Claude Desktop 20.12914.0 or later. User text can still appear in skill scan records and in ratings of replies, even with the content capture key, `otlpContentCapture`, turned off.